Because organization admins on Claude Platform hold the Workspace Admin role everywhere, no workspace lacks the role they need to create a key there. An organization developer qualifies by being a member of the workspace. Holding Workspace Admin, Workspace Limited Developer, or Workspace Developer in the workspace also qualifies a person. These are the people who may create a personal Developer API key scoped to one workspace.